**If I warm the cache from one team's workspace, do the other teams benefit?**

*One organization, several teams, one shared system prompt.*

The platform decides that. On the Claude API, Claude Platform on AWS and Microsoft Foundry, prompt caches are isolated between workspaces. Each workspace builds its own cache, so an entry written by one team's workspace cannot be read from another's, even inside the same organization and with the same prompt. Every workspace on those three platforms performs its own cache write.

Amazon Bedrock and Claude Models on Google Cloud (Google managed) draw the line differently: caches there are isolated by organization only.

On every platform, separate organizations never share caches, and a hit still requires an identical prefix within the cache lifetime, 5 minutes by default.